**Quick way to list and call my MCP server's tools from a terminal, without Claude?**

Use the MCP Inspector's command-line mode. With the server running, this command lists the tools it advertises:

```bash
npx @modelcontextprotocol/inspector --cli http://localhost:3000/mcp --transport http --method tools/list
```

Swap `http://localhost:3000/mcp` for your own server's URL. To call one of the tools instead of listing them, change `--method` to `tools/call` and add the `--tool-name` and `--tool-arg` options. Running the Inspector is the recommended step before you connect the server to Claude as a custom connector, since it lets you verify protocol compliance and inspect tool schemas first.